Large MCP tool results meet two limits on a self-hosted Claude Managed Agents server. A response bigger than 8 MiB is refused, even if the configured cap is higher. Separately, a session retains only a configured number of bytes from each result, and the server discards the remainder. That number, `8388608` (8 MiB) unless changed and never below `1024`, comes from `mcp.max_result_bytes` or `CMA_MCP__MAX_RESULT_BYTES`.